**How to Adapt a Claude for Legal Artifact to a Team**

Claude for Legal includes a gallery of artifacts, interactive tools such as trackers and dashboards that Anthropic introduced for legal work on October 28, 2026. These steps take a team from a first look to a shared tool.

1. **Study the example.** Every artifact in the gallery opens with one, which shows how the work comes together before any of the team's data or connectors are added.

2. **Connect existing systems.** Anthropic says artifacts work best when linked to the systems a legal team already uses. Connectors bring in playbooks or research sources, so nobody has to upload documents manually. By October 28, 2026, Anthropic had added more than 60 legal connectors since the launch of Claude for Legal, among them Bloomberg Law, Filevine, Ivo, Legora, and Patlytics.

3. **Ask Claude to tailor it.** Legal professionals can ask Claude to fit an artifact to their team.

4. **Review the first pass.** In the workflow Anthropic describes, the professional supplies documents and sources, Claude does the first pass, and a lawyer applies judgment to the results. Each answer or output links to its source.

5. **Share it.** A legal team can work on an artifact with colleagues across the business or with clients and partners outside it. According to Anthropic, the sharing settings ensure privacy and support ethical walls between teams.

6. **Plan a wider rollout.** An organization can talk to Anthropic's sales team or work with an implementation partner. The partners include Accenture, AnswerRocket, Caylent, Deloitte, KPMG, Lazer, Perficient, phData, Protiviti, Provectus, PwC, Sia Partners, and Tenex.